**Worked example: fixing a statement of facts under the brief-section-drafter rules**

The brief-section-drafter skill (litigation-legal plugin, Anthropic's claude-for-legal repository) treats a statement of facts as "advocacy through selection and sequence, not argument." Three common faults show how its rules apply.

**Fault 1: argument presented as fact.** A draft reads, "The contract unambiguously required X." The skill classes that sentence as argument. Its factual counterpart is "The contract stated 'X.'" Persuasion comes instead from framing: deciding which facts lead, which get one line, and which are left out because they are neither necessary nor helpful. The order is chronological unless there is a reason to depart from it.

**Fault 2: a concession standing in for a cite.** Suppose a fact is supported only by a note that the other side conceded it. The skill says "or conceded" is not a substitute for a record cite. The repair is to cite the stipulation document, or the hearing transcript where the concession was made. Every fact in this part of the brief needs a page and line reference, a docket entry, or an exhibit.

**Fault 3: unconfirmed support.** Suppose Claude has a fact that it has not matched to the record. It is told to write `[VERIFY: specific factual assertion]` inline, or `[CITE NEEDED: ...]` when the fact is believed true but its cite is not yet pinned. The third marker, `[UNCERTAIN: ...]`, is for legal propositions not confirmed against current authority. Until such markers are resolved, the draft is not final.

These repairs follow from the skill's general rule for any brief section: each fact gets a record cite (Bates number, deposition page:line, or exhibit), and each legal proposition gets a case cite with a pincite to the specific passage.